**`coordinate` and `text` on the five click members**

`coordinate` and `text` are the two optional inputs of `left_click`, `right_click`, `middle_click`, `double_click` and `triple_click` in the Claude API toolset `computer_toolset_20260801`. `coordinate` is `[x, y]`; leaving it out clicks at the current cursor position. `text` lists modifier keys: `shift`, `ctrl`, `alt`, `super` (Command or Windows key), or a `+`-joined combination like `ctrl+shift`. Those modifiers stay down only for that click or scroll, unlike `hold_key`.

```json
{"type": "tool_use", "id": "toolu_...", "name": "left_click", "toolset_name": "computer", "input": {"coordinate": [500, 300], "text": "shift"}}
```